Developers deciding whether to let people sign in to a product with their Claude account should plan for changes to endpoints, parameters, and behavior, and should know that production use might not be a suitable fit yet. The reason is the feature's status: Anthropic provides signing in with Claude as prerelease software, classed as a Beta Service. The Service Specific Terms govern it, alongside the developer's own Anthropic agreement (the Commercial Terms of Service, for example).